**Q: For updating or removing a single vault credential in Managed Agents, does the vault ID go first, as it does when creating one?**

It doesn't. In the Anthropic TypeScript SDK, the beta methods that act on one credential take `credentialID` as their first argument, not `vaultID`:

```ts
client.beta.vaults.credentials.retrieve(credentialID, { ...params })
client.beta.vaults.credentials.update(credentialID, { ...params })
client.beta.vaults.credentials.delete(credentialID, { ...params })
client.beta.vaults.credentials.archive(credentialID, { ...params })
```

`retrieve`, `update` and `delete` call GET, POST and DELETE respectively on `/v1/vaults/{vault_id}/credentials/{credential_id}`. `archive` sends POST to `/v1/vaults/{vault_id}/credentials/{credential_id}/archive`. For types, `delete` returns `BetaManagedAgentsDeletedCredential`, and the other three return `BetaManagedAgentsCredential`. The vault ID leads only for `create` and `list`.